During initialization, Model Context Protocol (MCP) parties need a way to say which request types can be wrapped in a task for polling and deferred results. SEP-1686, the Tasks proposal created on 2025-10-20, handles this with boolean properties grouped by request category, each showing whether a particular request type supports task augmentation. That structure is the `tasks` capability. Declaring it is a MUST for both servers and clients that support task-augmented requests. The rule describes the experimental feature shipped in the `2025-11-25` specification; in the draft specification, tasks move to the `io.modelcontextprotocol/tasks` extension.